A claims agent that normally looks up records one tool call at a time can be rebuilt so that each claim needs just one request. The Claude Cookbook (August 9, 2026) fetched results from all the retrieval tools in advance, such as `get_claim`, `get_policy` and `check_fraud_signals`, and wrote them into the user message for that claim. It left the explicit `cache_control` breakpoint on the system prompt all claims share and offered the model nothing but the terminal, decision-making tools. Restructured this way, the ten claims became independent single-shot requests suitable for the Claude Batch API.